Judging a Claude Managed Agents session (beta) by its last few events isn't enough after a reconnect: the calls still waiting are determined from the entire history, which C# code reads with `(await client.Beta.Sessions.Events.List(session.ID)).Paginate()`. One group of events is set aside while doing so. They don't affect which calls get an answer, and the client doesn't mark them as handled, so it won't skip them later on the stream. They are the events that lack `ProcessedAt`.